`AnthropicWebhookException` is what `client.beta().webhooks().unwrap(...)` throws in the Anthropic Java SDK in place of returning an event for a Claude Managed Agents (beta) webhook. The method checks two things, the signature and the timestamp, and parses the event for the caller. When the client was built with `fromEnv()`, the secret for the check is read from `ANTHROPIC_WEBHOOK_SIGNING_KEY`.

```java
var client = AnthropicOkHttpClient.fromEnv();
var webhookEvent = client.beta().webhooks().unwrap(UnwrapWebhookParams.builder()
    .body(rawBody)
    .headers(Headers.builder().putAll(requestHeaders).build())
    .build());
```

Here `rawBody` is the request body exactly as received.